Notifications in Claude in Chrome are turned on in the extension settings. With them enabled, the user is alerted when Claude finishes a task or when it needs approval. During an email cleanup, for example, a desktop notification appears once the list of flagged emails is ready for review. This is useful because Claude keeps working while the user is in other tabs, as long as Chrome is open.